`hooks` and `statusLine` are two Claude Code settings that an organization can put in the JSON on the **Claude Code** page of the Enterprise Admin Console, provided it manages Claude Code in the terminal from that console. Each of them runs commands on the developer's own computer. Claude Code treats both as managed settings, so the developer isn't asked for approval before they take effect. They need Claude Code 2.1.336 or later.